**Rewriting the prompt for the fifth time**

Marathon training plans from a running app keep skimming over the hard parts, such as how to rebuild mileage after a missed week. The developer, who uses `claude-fable-5-2` with thinking on the Claude API, has spent an afternoon adding sentences like "consider this more carefully."

The order of fixes should be reversed. When answers are shallow with thinking in use, raise effort first. Effort sets how many tokens Claude spends on the whole response, and that includes how often and how deeply it thinks before answering. Claude Fable 5.2 thinks before almost every reply at `high` effort and higher. Only after effort is raised does it make sense to steer the thinking from the prompt. A generic "think step by step" line isn't needed, since thinking already does that work.